The treasurer of an amateur theatre group is wary of connecting an AI assistant to anything with a balance, in case it spends the group's money unprompted. She asks what happens when the transcription credits run low during a busy rehearsal season. According to the Scriptivox listing in the Claude marketplace, Claude never pays for anything through the plugin. When the account is connected on API credits, one of the two options offered at connection alongside a Scriptivox plan, Claude can hand her a checkout link. She then pays on that page herself. Claude's part ends at passing along the link, and the payment itself stays with her.